**Q: Apart from published reports, does Anthropic use my Anthropic Interviewer answers for anything else? And is my account info part of that?**

Both may be used. If you completed a session on or after March 23, 2026, Anthropic may use your responses and your account information for research and improvements. This use comes in addition to publishing or sharing aggregated or de-identified research summaries. Account information is in scope because Anthropic Interviewer, the research survey tool on Claude Free, Pro and Max, collects associated account data along with the answers you give. In short, expect that what you said in the interview and your account information can each feed Anthropic's research and improvement work.